**`CLAUDE_CODE_BYOC_ENABLE_DATADOG`**

`CLAUDE_CODE_BYOC_ENABLE_DATADOG` is the one telemetry control specific to Claude Code self-hosted environments, which are in public beta on Team and Enterprise plans. Setting it to `1` opts in to Datadog operational metrics, and without it those metrics stay off. Like other telemetry variables, it goes on the runner process, the program that executes Claude Code cloud sessions on your hosts:

```bash
export CLAUDE_CODE_BYOC_ENABLE_DATADOG=1
```